Personal keys and service account keys act as the user or service account they are linked to. In the Usage and Cost Analytics API (beta), their requests therefore list that identity under `actor`, the dimension for who a request is attributed to, and the key's ID under `api_key_id`. Workspace keys (legacy) have no linked identity, so the key itself is reported as the `actor`, and its ID again fills `api_key_id`.